`Error: --agents file not found: <path>` tells you that no file exists at the path Claude Code took from the `--agents` flag. A wrong path is one cause, and quoting is another. Claude Code reads any value that doesn't begin with `{` and isn't valid JSON as a path, so inline JSON that your shell mangled can fail with this message too. Check the path or the quoting, then run the command again.